**Q: Claude for Government tells people "Login timeout. Please sign in again." a moment after they finish at our SAML provider. They aren't being slow, so how is it timing out?**

The message can appear right after sign-in at the provider for reasons unrelated to the person's speed. A SAML response that arrives outside its validity period can produce it, and so can a response that names the wrong audience.

Check both. First, check the clock on each identity provider server that your agency runs. Second, set the audience in your provider to your tenant's **SP Entity ID / Audience** value from Claude for Government.